Handling and reading PDFs accounts for seven of the 15 tools in CiteLLM, a connector that can be added to Claude from the Claude marketplace. Two names concern uploads: `citellm_open_pdf_upload` and `citellm_prepare_pdf_upload`. Three concern reading and searching: `citellm_read_pdf`, `citellm_read_pdf_pages` and `citellm_search_pdf`. The other two are `citellm_refresh_pdf_access` and `citellm_delete_pdf`. All 15 of the connector's tools share the `citellm_` prefix.